`ant auth login --profile <new name> --workspace-id <id>` is one way to get a credential for a workspace that the beta Anthropic Terraform provider has just created. That credential runs a second configuration, which manages Managed Agents resources there. The alternative is a federation rule created for that workspace by the first configuration, which must then also add the rule's service account to the workspace with `anthropic_workspace_service_account`.